**Q: Which Verification Portal answers for Enterprise Frontier Safeguards send me to support if I need to change them?**

Two can't be reversed on your own. You can't move an organization from **Customer use** back to **Internal use**, and you can't remove the record that an organization doesn't process protected health information (PHI). Both go through Anthropic support. Removing that record can end the organization's access to Enterprise Frontier Safeguards (EFS, in beta) and make its API requests fail.

The opposite direction isn't always self-serve either. Support handles some switches from **Internal use** to **Customer use**, for example for organizations whose company accepted the terms, and for organizations with Cyber Verification Program access or any form of zero data retention.